**Starting fresh without the history**

Fatima is connecting a triage agent to a busy team chat. She wants it to react only to messages from today onward, and she has started writing a filter to throw away old ones on first connection.

The filter is unnecessary. The Model Context Protocol (MCP) Events extension (SEP-3415, created 2026-10-05, status Final) tracks progress with a cursor, an opaque string managed by the server that represents a position in the event stream. Passing a null cursor means "start from now" in any delivery mode, whether poll, push or webhook:

```json
"cursor": null
```

No historical events are replayed. The server returns a fresh cursor for the current position, which Fatima's client can persist and send back later to resume. If the event type does not support replay, the server returns `null` instead of a fresh cursor.